Naming conventions at a satellite-imagery firm call for a team suffix on every release, and the developer connecting Claude to the archive tools asks whether the standard name can change. It can. A Claude Enterprise MCP tunnel Helm install is called `mcp-tunnel` in the setup steps, and another name must still contain `mcp-tunnel`. Pick one when:

* You want a different release name.
* The `mcp-tunnel` namespace already hosts a running tunnel stack.
* You use Argo CD, and an Application or an earlier install's namespace has that name. The exception is reusing your files after a compromise.

The chosen name replaces `mcp-tunnel` in each step and command, and it is also the namespace:

```bash
kubectl create namespace mcp-tunnel-archive
```

The substitution applies to this install alone. An existing install stays untouched, since reusing its name can replace the running stack.